**Q:** How would I wrap one participant's Zoom Video SDK for Web video in a React component?

**A:** The video-rendering guide in the partner-built Zoom plugin for Claude gives a `VideoTile` component with props `userId`, `stream` and an optional `quality` that defaults to `VideoQuality.Video_360P`. Its `useEffect` awaits `stream.attachVideo(userId, quality)`, checks a `mounted` flag, then clears a container ref and appends the element. The effect's cleanup calls `stream.detachVideo(userId)` if the video was attached.

```typescript
const containerRef = useRef<HTMLDivElement>(null);
const [isAttached, setIsAttached] = useState(false);

useEffect(() => {
  let mounted = true;

  const attachVideo = async () => {
    if (!containerRef.current || !stream) return;

    try {
      const element = await stream.attachVideo(userId, quality);
      if (mounted && containerRef.current) {
        containerRef.current.innerHTML = '';
        containerRef.current.appendChild(element);
        setIsAttached(true);
      }
    } catch (error) {
      console.error('Failed to attach video:', error);
    }
  };

  attachVideo();

  return () => {
    mounted = false;
    if (isAttached) {
      stream.detachVideo(userId).catch(console.error);
    }
  };
}, [userId, stream, quality, isAttached]);
```